School cafeteria menus are planned with Claude, which in one turn fetched a supplier's catalog page and called the district's pantry and headcount functions. The headcount call timed out, so the planner returned only the pantry result and got this from the Claude API:

```text
`tool_use` ids were found without `tool_result` blocks immediately after: toolu_01PjgRJLbXrXEMZwDNYLnBqk. Each `tool_use` block must have a corresponding `tool_result` block in the next message.
```

This is the client tool error, which concerns tools that the planner's own code runs. It is raised earlier than the error about an unresolved server tool call, such as the deferred `web_fetch`. Three kinds of follow-up message cause it:

- one that answers only some of the client `tool_use` IDs, as here
- one that puts content before the results
- one with no `tool_result` blocks at all

Send one `tool_result` per `tool_use` block, with nothing else in the message.